**Q: Surely every Claude Enterprise MCP tunnel has a `tunnel-client` container? My old chart 2 install shows none, so I assume someone deleted it.**

Nobody deleted it. Chart 2, the Helm chart of the MCP tunnels research preview, never had a tunnel client image. Its proxy image is `mcp-proxy`.

You're thinking of the current release, which has two images: `tunnel-client` and `tunnel-gateway`, the proxy. Anthropic's release workflow signs both images and the Helm chart. Helm, Argo CD, and Docker don't check those signatures, so verify them yourself before each install or upgrade. Don't swap the old install's chart to get the client image. A tunnel whose page shows "This is a beta tunnel" has to be replaced with a new one.